**Troubleshooting: the agent can't print its dynamic workflow**

*Product:* Claude Managed Agents (beta, `managed-agents-2026-04-01`), dynamic workflows.

*Symptom:* You asked the session's agent to print the workflow it wrote for a workflow run, and you got nothing usable, or you couldn't ask at all.

*Things to check:*

- **No run has happened yet.** There is no run whose workflow could be printed.
- **A run is still open.** The request belongs after the work is done.
- **The session is archived.** The workflow can't be obtained from it.
- **The agent no longer has it.** Look for `agent.thread_context_compacted` on the session's primary thread. After that event the workflow may be gone from the agent's context.
- **The names disagree.** If the printed phase names don't match the run's `workflow_run.created` event, treat the workflow as not obtained.

*A fix that doesn't work:* telling the agent to do the job again. A new run comes with a new workflow, so a repeat reveals nothing certain about the one that the earlier run used.

*What to do instead:* work from the run's events and threads, which you can read without a paid turn. `workflow_run.created` lists the phases. Each thread (a context-isolated event stream within the session) has its first input on record, and an agent that the workflow defined has its `system` prompt on the thread's `agent`. From these you can see how the work was split and what each thread was first told. When you report a diagnosis or make a change on this basis, label it as an inference from events and threads, since you have not read the workflow.